**Is there anything that lets Claude Code understand C and C++ through a proper language server?**

Yes. Clangd LSP is a plugin in the Claude plugin marketplace, listed at claude.com/marketplace/plugins/clangd-lsp, and it exists for this purpose. It integrates clangd, the official LLVM/Clang language server, into Claude Code so that Claude can give intelligent assistance with C and C++ code. A language server is a program that analyzes source code and supplies information about it to another tool, and here that tool is Claude Code. The marketplace sums the plugin up in one line as a "C/C++ language server (clangd) for code intelligence." The clangd program itself has to be installed on your system for the plugin to work.